To try the pre-renewal briefing agent from Anthropic's agent-sdk-workshop, the one that examines usage, interaction history and risk signals for mock customer accounts, a participant calls the `./workshop` script with `breakout` followed by the exercise name. The exercise is titled Account Intelligence Agent, and on the command line it is written `account-intelligence`:

```bash
./workshop breakout account-intelligence
```